Developers who want to build and deploy full-stack apps on Base44 with Claude can find a plugin for that job in the Claude plugin marketplace on claude.com. It supplies skills for managing projects from the command line and skills for development with the JavaScript/TypeScript SDK. The plugin carries the same name as the apps it targets: Base44.